A developer porting a chess-coaching site to the Claude API expects a pricing-plan picker during signup and never sees one. His first limits are also lower than the standard numbers he had planned around.

Claude API limits are defined by usage tier, and organizations are placed on a tier automatically, based on usage history and account standing. A new organization, or one with limited usage history, may start in the Evaluation tier, where limits are below the standard limits while account history is established.

The placement is not permanent. Organizations can move to a higher tier over time as they use the API. To see where the chess site stands today, he can open the Rate limits page in the Claude Console at `platform.claude.com/spending/rate-limits`, which shows the organization's tier and current limits.